**Removed the budget from a Claude Managed Agents session. Which event confirms it, and is that the one that shows spend so far?**

Those are two different events. The confirmation is `session.updated`, which fires when a session update changed at least one field. It carries only the changed fields, and a budget removal appears as `budget: null`. A field missing from the event simply wasn't changed, whereas an explicit `null` on `budget` means the budget is gone.

Spend comes from `session.usage`, a snapshot of the session's cumulative usage and tracked list cost. Because the figures are cumulative, read the latest snapshot instead of summing several, which would count the same usage more than once.